**Claude Cowork: what a running task looks like**

Claude Cowork keeps a task visible while it runs. Progress indicators show what Claude is doing at each step, and Claude surfaces its reasoning and approach. On complex tasks it may coordinate multiple sub-agents working simultaneously. The user can jump in mid-task to course-correct or add direction, or open the same session on another surface to monitor progress, answer Claude's questions, or redirect the work. Stepping away and returning when Claude finishes is also an option.